On call for an online retailer, Marcus discovers that Anthropic has stopped polling his identity provider for signing keys. Nobody on his team switched anything off, and he wants the fetching to resume.

JWKS polling, the fetching of signing keys for a federation issuer (a trusted external OIDC provider), is paused automatically by the system. The way to re-enable it is the Claude API's beta Update Federation Issuer endpoint, with `jwks_polling_disabled` set to `false`:

```bash
curl https://api.anthropic.com/v1/organizations/federation_issuers/$FEDERATION_ISSUER_ID \
    -H 'Content-Type: application/json' \
    -H 'anthropic-version: 2026-10-21' \
    -H "Authorization: Bearer $ACCESS_TOKEN" \
    -d '{"jwks_polling_disabled": false}'
```

Marcus fills `$ACCESS_TOKEN` with an OAuth access token that has the `org:admin` scope, since Admin API keys are not accepted. The parameter works in one direction only. `false` is the single accepted value and `true` is rejected, so Marcus cannot use this parameter to pause polling himself.